Mateo is the only programmer at a regional museum. He has been using Anthropic's terminal coding assistant to work on the collection's website, and he has nobody down the hall to compare notes with. He would like to ask other users a question and talk about what he is building.

The place for that is the Claude Developers Discord, reached at https://anthropic.com/discord. It is a community that connects developers who use Claude Code, Anthropic's agentic coding tool. The anthropics/claude-code README invites people to join and names three things to do there: get help, share feedback, and discuss projects with the community.

All three fit Mateo's case. He can post his question, pass along his impressions of Claude Code, and describe the museum site to other developers. For reporting a bug, the README separately lists the `/bug` command and GitHub issues.